**Q: What URL do I register so that Claude Managed Agents can call back to my custom tool? I figured I'd need a webhook route and some way to authenticate it.**

There's no URL involved in this pattern, since your orchestrator works as a client and not as a server. The `agent.custom_tool_use` event arrives on the SSE stream that your process already holds open with your Anthropic API key. After running an allowed call, the process sends `user.custom_tool_result` back with `events.send()`, under that same key.

Both directions of the exchange ride on your Anthropic API key. Running custom tools on your side therefore exposes no public endpoint, and nothing unauthenticated is listening for requests.